One request yields one completion when a developer uses the OpenAI SDK against the Claude API, a setup that Anthropic supports through a compatibility layer intended mainly for testing and comparing models. A script written to loop over several alternative answers will find a single entry every time. That entry sits in the response's `choices[]` array, which never holds more or fewer than one element. In the OpenAI Python SDK, the text of that lone entry is at `response.choices[0].message.content`.